A spreadsheet of agent IDs, updated by hand and often stale, is how a pet-supply shop's developers keep track of their Claude Managed Agents. They made each agent with the `ant` CLI's one-off beta commands, `ant beta:agents create <<'YAML'` and `ant beta:agents update --agent-id ... --version N`. That route works, but tracking the IDs is left to the developer.

With `ant apply`, agents are files in the repository and the IDs are recorded in `claude-lock.json`, which gets committed. Each key under `resources` is the file's path exactly as the plan prints it, including a leading `./`:

```sh
AGENT_ID=$(jq -r '.resources["./agents/summarizer.md"].id' claude-lock.json)
```

One warning applies to the switch: `ant apply` cannot adopt an agent created with `ant beta:agents create`. A file describing such an agent creates a second one.